**`--aws-sigv4` for Create External Storage on Claude Platform on AWS**

`--aws-sigv4` is the curl option that signs a Create External Storage request on Claude Platform on AWS, where AWS SigV4 takes the place of a Bearer API key. The beta endpoint registers a bucket in the organization's own cloud account and needs the `efs-2026-10-01` beta header. The option is joined by the AWS keys, a session token header and a workspace ID header:

```bash
curl https://aws-external-anthropic.$AWS_REGION.api.aws/v1/organizations/external_storage \
    -H 'Content-Type: application/json' \
    -H 'anthropic-version: 2026-10-21' \
    -H 'anthropic-beta: efs-2026-10-01' \
    --aws-sigv4 "aws:amz:$AWS_REGION:aws-external-anthropic" \
    --user "$AWS_ACCESS_KEY_ID:$AWS_SECRET_ACCESS_KEY" \
    -H "x-amz-security-token: $AWS_SESSION_TOKEN" \
    -H "anthropic-workspace-id: $ANTHROPIC_AWS_WORKSPACE_ID" \
    -d '{"provider_config": {"account_id": "111122223333", "bucket_name": "acme-safety-retention", "region": "us-east-1", "type": "aws"}}'
```